# Tool names and property names: two alphabets, two length limits

Claude Managed Agents (beta on the Claude API and Claude Platform on AWS, header `managed-agents-2026-04-01`) lets a worker in a self-hosted sandbox act as the client of a private MCP server. Each server tool is declared on the agent as a custom tool, meaning a tool that your own code runs. Two kinds of identifier appear in that declaration, and their rules are easy to mix up.

| | Tool `name` | Property name in `input_schema` |
| --- | --- | --- |
| Length | 1–128 characters | 1–64 characters |
| Letters, digits, underscores, hyphens | Allowed | Allowed |
| Dots | Not allowed | Allowed |
| Spaces | Not allowed | Not allowed |

The string `shipment.carrier` shows the difference. It is a valid property name, but as a tool name it has to become something like `shipment_carrier`. Length works the other way: a 90-character identifier fits a tool name and exceeds the property limit.

Tool names carry two further restrictions. The prefixes `mcp__` and `ant__` are reserved, so `mcp__track_parcel` is refused although every character in it is legal. A name also cannot match a built-in agent tool, so a server tool called `bash` or `read` needs a new name before you declare it.

These checks fall to you because the SDK's client-side MCP helpers keep the names and descriptions that the server supplies. For most servers that is convenient: the majority of schemas go through unedited, and keywords that MCP servers commonly emit, `additionalProperties` and `title` among them, are accepted.

When you do rename, remember that the declared `name` must match the tool that your worker registers.